Tella is a plugin listed in the Claude marketplace, at claude.com/marketplace/plugins/tella. Its listing describes it as a way to "Edit your Tella videos with Claude." According to that listing, the plugin does two things: it connects the Tella MCP server, and it adds a set of skills for working on videos. The marketplace entry carries the single word Tella as its name.